Step 8 of the subpoena-triage skill, part of the litigation-legal plugin in Anthropic's claude-for-legal repository, is where the triage memo gets written. The memo is saved to a folder named after the subpoena's slug, its short identifier:

```
~/.claude/plugins/config/claude-for-legal/litigation-legal/inbound/[slug]/triage.md
```

The first thing in the file is a work-product header. Its wording is taken from the `## Outputs` part of the plugin config and changes with the role of the person using the plugin.